A new study coordinator at a hospital notices that a nurse skipped a step the study plan required, and she is unsure whether that counts as something she must record. The clinical-trial-protocol skill, part of Anthropic's life-sciences repository, has a plain definition she can apply. It calls this a protocol deviation and defines the term as "Any departure from protocol procedures, inclusion/exclusion criteria, or good clinical practice." Three things fall under it. One is straying from the procedures the protocol lays out. Another is departing from the inclusion/exclusion criteria, the rules on who may and may not join the trial. The third is departing from good clinical practice, abbreviated GCP. Since the skipped step was a protocol procedure, it meets the skill's definition, which appears in Section 10.10 of the protocols the skill generates.